Effort curves, which relate a Claude model's effort level to its eval score, belong to one model family each and should be measured again for every family in a cost search. They are not always monotonic. Among the measured cases, one family scored better at medium effort than at high. Another case showed a score curve with a knee, a bend that stays invisible when only the lowest and highest effort levels are sampled.